A listener for the session is already attached by the time the join begins in the Zoom plugin's Android Video SDK example, which comes from the partner-built Zoom plugin in the anthropics/knowledge-work-plugins GitHub repository. The Kotlin code first initializes the SDK with `videoSdk.initialize(initParams)` and confirms that this worked. Next comes the listener, and `videoSdk.joinSession(...)` follows. The line that performs the registration in the middle of that sequence is:

```kotlin
videoSdk.addListener(sessionListener)
```